**Turning on Claude Code auto mode with Bedrock, Vertex, or Foundry**

People running Claude Code through Bedrock, Vertex, or Foundry gained access to auto mode on May 30, 2026, with version 2.1.158. Two conditions applied in that release. The models covered were Opus 4.7 and Opus 4.8, and the feature was opt-in, so it had to be requested explicitly. The request was an environment variable with the value `1`, named `CLAUDE_CODE_ENABLE_AUTO_MODE`:

```bash
CLAUDE_CODE_ENABLE_AUTO_MODE=1 claude
```